Microsoft Foundry (hosted on Azure) supports per-message effort in beta on five models: Claude Opus 5.5, Claude Opus 5, Claude Sonnet 5.6, Claude Sonnet 5.5 and Claude Haiku 5.5. This Messages API feature changes effort mid-conversation through a `system` message with `output_config.effort`. The Azure-hosted list is shorter than the one for Microsoft Foundry (hosted on Anthropic), since it leaves out the Fable models, the Mythos models and Claude Opus 5.6.